# Pre-launch checklist: an assistant whose tools and instructions change while it runs

Work through these items before shipping a Claude API assistant that uses prompt caching and lets users switch modes or enable plugins partway through a conversation. A cache entry covers a rendered prefix in the order tools, system, messages, so top-level edits are the thing to look for.

**1. Mode switches leave the top-level `system` field alone.** Rewriting it invalidates the system and messages caches. Append the new instructions as a message instead. On supporting models this needs no beta header:

```json
{"role": "system", "content": "The user switched to review mode. Comment on the draft without rewriting it."}
```

**2. Plugins leave the top-level `tools` list alone.** Adding or removing a definition there forces a full rebuild of the cache. `tool_addition` and `tool_removal` blocks change the tool set while the cache survives.

**3. Each feature sends its own beta header.**

| Feature | Beta header |
|---|---|
| Plain system message | none |
| Tool addition or removal blocks | `mid-conversation-tool-changes-2026-07-01` or `inline-tools-2026-09-15` |
| Reminder with `clear_at` | `mid-conversation-system-clear-at-2026-08-21` |
| Effort change | `mid-conversation-output-config-2026-07-01` |

For tools, either of the two headers is enough.

**4. The model is on the supported list.** Plain system messages, `clear_at: "next_user_message"` reminders and the tool blocks are available on the same models:

- Claude Opus 4.8, 5, 5.5 and 5.6
- Claude Fable 5, 5.1 and 5.2
- Claude Mythos 5, 5.1 and 5.2
- Claude Sonnet 5.5 and 5.6
- Claude Haiku 5.5

Claude Sonnet 5 does not support `tool_addition` or `tool_removal`. The effort form has a separate list of models, so being on this one does not establish support for it.